The Code Modernization Playbook from Anthropic recommends engaging AI tools as thought partners in architectural discussions that go beyond simple code generation. It says agentic coding tools like Claude Code demonstrate particular strength in teaching concepts, debugging complex issues and supporting long-form thinking about system design. According to the playbook, these tools walk developers through the reasoning behind architectural decisions, so teams understand why a change improves the system as well as what to change. It adds that they enable newer developers to architect systems and perform modernizations without an expert-level understanding of the codebase.